Suppose an application sends text and images together, needs a 1M-token context window, and expects a text reply of up to 128K tokens from a synchronous Messages API call. Those requirements match the capabilities of Claude Sonnet 4.6, a legacy Claude model whose input types are text and images and whose output type is text.